A team that rewrites its agent's system prompt in Claude Managed Agents ends up with two versions: the earlier one, untouched, and a new one carrying the revised prompt. The same holds for any update that changes the agent, since no version is modified after it exists. This property is called being immutable per version. It is also why an agent accumulates a history that Ruby code can enumerate with the beta call `client.beta.agents.versions.list(agent.id)`, and why a session's agent reference can include a `version` beside the `id`.